`CLAUDE_CODE_DISABLE_FILE_MENTIONS` is an environment variable that Claude Code added in version 2.1.299 on October 14, 2026. It changed what Claude receives when a prompt mentions a file with `@`. With the variable in effect, Claude is given the path of each mentioned file rather than the file's contents, and it reads the file with its own file tools.